`@canopy/shared` is the name that the Canopy build plan gives to the `shared/` package of Canopy, the sample project management app specified in Anthropic's archived `riv2025-long-horizon-coding-agent-demo` repository. The plan shows this for its `package.json`:

```json
{ "name": "@canopy/shared", "main": "src/index.ts" }
```

The package holds Zod schemas that serve as the single source of truth for request and response types. Frontend and backend both import from it, and the plan says this makes contract mismatch impossible at compile time.